**Q: I'm guessing the cold-call-prep skill in the claude-for-legal Law Student plugin reads my professors from a saved config, so I don't retype them each time. Is that right?**

That's right. The first thing cold-call-prep does is load this file:

```
~/.claude/plugins/config/claude-for-legal/law-student/CLAUDE.md
```

From it, the skill takes your current class list, your professors and your learning style. It then combines that saved profile with whatever you supply for the session: a case name, case text, casebook pages or a reading list. The professor information matters because the skill adjusts its predicted questions to each professor's known tendencies, and tone and focus vary from one professor to the next.